**Q: A teammate and I both saw wording about "not eligible yet" for EFS at different companies. She got an emailed decision; I never did. Why the difference?**

You probably hit two different signals in Anthropic's Verification Portal.

The first comes at submission. A sent Enterprise Frontier Safeguards (EFS, in beta) application shows **In review**. If a message appears in its place saying that your organization isn't eligible yet, the portal never sent the application, and no decision follows. That matches your case.

The second is the decision status **Not eligible yet**. It means that Anthropic didn't approve the application, or that an approval ended. With that status, wait until the reapply time on the page and click **Apply again**, or click **Contact support** if no time is given.